A campus budget committee member is weighing whether to buy an AI tool only for researchers who request it or to make it available to everyone. He asks how another school reasoned about the choice.

Syracuse University chose universal access, and Jeff Rubin, its Senior Vice President and Chief Digital Officer, explained why in a Q&A with Anthropic. He recalled saying early on: "we're not just going to adopt AI. We're going to equip our people to use AI effectively." In his account, that goal meant giving everyone access to Claude, Anthropic's AI model. He compared it to how the university already handles Microsoft Office, which it provides to its community. Under that reasoning, Claude went to every student, faculty member and staff member at Syracuse rather than to a selected group.